**Outlook conversations gone after signing out, Excel conversations still there**

A user who signs out may find Outlook conversations permanently missing while Excel, PowerPoint, and Word conversations and memory notes remain. Switching accounts can have the same result, although a switch does not trigger it in Claude for Government or on a third-party platform connection that is not managed from the Enterprise Admin Console. Restoring is impossible, since no server holds a copy. This is how Claude for M365 handles Claude for Outlook data in the storage it is using when a sign-in ends.